The operations lead of a logistics company has been walking from desk to desk, adjusting Claude's desktop app by hand for each new dispatcher. He asks the systems administrator whether Anthropic offers anything meant for setting the app up as an organization.

Claude Desktop supports enterprise configuration, so that is the topic the administrator should look up. The Claude Help Center covers it in an article titled "Enterprise configuration", found in the Claude Desktop collection under the General heading. It sits beside two platform deployment guides, "Deploy Claude Desktop for Windows" and "Deploy Claude Desktop for macOS". The administrator uses the matching deployment guide to roll out Claude Desktop and reads "Enterprise configuration" for configuring it.